**Choosing a bedrock-runtime model for non-blocking summaries**

Applications on Amazon Bedrock (bedrock-runtime) that summarize history without pausing the conversation can choose from sixteen models: Claude Fable 5.2, Mythos 5.2, Fable 5.1, Mythos 5.1, Fable 5, Opus 5.6, Opus 5.5, Opus 5, Opus 4.8, Opus 4.7, Opus 4.6, Sonnet 5.6, Sonnet 5.5, Sonnet 5, Sonnet 4.6, and Haiku 5.5. The separate Amazon Bedrock entry lists eleven. The feature is background compaction, offered here in beta through InvokeModel with `compact-2026-09-04` in the request body.